**Why an MCP server books the room for the wrong event**

Ana starts planning a team offsite, then starts a client workshop, then asks Claude to add room 3 to the offsite. If the MCP (Model Context Protocol) server defaults to her most recent event, room 3 goes to the workshop. Switching to a lookup by event name is unreliable too, since two events can share a name. Both failures disappear when every event has its own unchanging ID: the conversation tells Claude that Ana means the offsite, so Claude passes the offsite's ID to the server. This ID is called a handle.